A spoken holding phrase, a status line, the thinking display and streaming all shape what a user gets while waiting on the Claude API, and together with no thinking up front they are the levers for silence before the first visible output. Their effect is more on how long the wait feels than on how long it lasts. One caution applies: a display setting can itself delay the first text.